# Review of shell commands in Manual mode (Claude Desktop on 3P with Microsoft Foundry)

Administrators who deploy Claude Desktop on 3P with Microsoft Foundry often associate the provider's safety review with Auto mode. From Claude Desktop 19.39161.1, a review also applies in **Manual** mode. A Manual mode session in the Claude tab asks the inference provider to review two things: the shell commands that Claude runs and the sub-agents that Claude starts.

## Scope

The review covers ordinary sessions in the Claude tab, the runs of a scheduled task, and any chat where advanced file analysis is on. Setting `autoModeEnabled` (**Allow Auto mode**) to `false` does not stop it, and Claude Desktop has no setting that switches it off.

## What the provider receives

Every request in such a session carries a description of the session. Folder paths and a user name are among the details included.

## Outcomes for a command

Two results change what the user experiences.

1. **The review flags the command.** The command is not executed, and Claude does not ask the user about it.
2. **The review returns no verdict.** The organization's `builtinToolPolicy` determines what happens. Under the default, the command runs, with one exception: Claude can refuse it when the content of the request prevented the review, as with a request that was too long. When the policy has `Bash` set to `"ask"`, Claude asks the user before running the command.

The `"ask"` value therefore governs commands that went unjudged. A command that the provider flagged is stopped without a prompt.